A support lead at an online bookshop asks Marcus, the team's engineer, which deployments of their ticket-triage agent were created during last month's trial. Marcus does not want every Claude Managed Agents deployment, only those for one agent inside one time window.

He uses the `anthropic_beta_deployments` data source of the Anthropic Terraform provider, which is in public beta. `agent_id` filters by agent ID. `created_at_gte` returns deployments created at or after a time, and `created_at_lte` returns those created at or before a time. All three take strings.

```hcl
data "anthropic_beta_deployments" "trial" {
  agent_id       = var.agent_id
  created_at_gte = var.window_start
  created_at_lte = var.window_end
}
```

Both time bounds are inclusive, so a deployment created exactly at the start or exactly at the end of the window appears in the results.